**What command starts the Claude apps gateway in a container, and which port do I expose?**

Use this as the container command:

```bash
claude gateway --config /etc/claude/gateway.yaml
```

The `gateway.yaml` file holds the options that the gateway reads at boot. Mount it read-only at that path, and supply secrets to the container as environment variables.

For the port, the gateway listens on whatever `listen.port` is set to in the config. The default is `8080`, so expose `8080` unless you've changed that setting. The `claude` binary here is the native Linux build from the standard Claude Code release, which includes the gateway.